How many organizations had moved AI agents past one-step jobs? A majority had: 57% reported agents running workflows with several steps, while only 10% reported agents limited to single-step tasks. These two figures come from "The current landscape," the chapter on agent deployment in the 2026 State of AI Agents Report, published by Anthropic.